**Q: My call to list skills on the Claude API came back with a 400. I assumed that always means a typo in my query string, but the URL looks fine. Where else should I look?**

Read the response body, because the List Skills endpoint (`GET /v1/skills`) has specific error codes that share that status. The code appears as the value of `error.details.error_code`. Two are defined for this endpoint:

- `claude_code_key_creator_not_member`, with HTTP status 400
- `organization_on_hold`, with HTTP status 400

Since both use 400, the status alone cannot tell you which one occurred, so have your error handling check `error.details.error_code`. These two are not the only possible failures: List Skills can also return the general HTTP errors that any Claude API method can return.